`policy-drafting`, an employment-legal plugin skill in Anthropic's anthropics/claude-for-legal repository, calls for a supplement for each jurisdiction where the rule differs from the core policy that applies everywhere. Its template is:

```markdown
### [State] Supplement

Employees working in [State] are subject to the following in addition to / instead of the core policy:

- [Specific difference]
- [Cite the state law if helpful]
```

The skill says to keep supplements tight: they hold only what is different and do not repeat the core.